A newspaper fact-checker receives an anonymous essay and an attached image that she suspects were made with AI. She drops the image into the free Claude Content Checker, which looks for a Claude-issued Content Credential (signed C2PA provenance metadata), and nothing turns up. Her newsroom also has private-preview access to Claude watermark detection, which searches text for the imperceptible watermark that supported Claude models embed, and the essay comes back clean too.

She still cannot report the material as human-made. A missing Claude mark does not show that content wasn't AI-generated or processed. Claude output can lack a detectable mark after heavy editing, when a passage is very short, when file metadata was stripped, or when that type of marking wasn't supported where the content was produced. She records the result as inconclusive.